Google can refuse a token exchange without recording it, so finding nothing doesn't rule out a refusal when a Google Cloud identity fails in Claude Tag with `injection failed`. What to search for depends on the federated setup. The Security Token Service API entry covers the exchange itself, the IAM Service Account Credentials API entry applies when a service account was named, and those two are in Cloud Audit Logs. Users of VPC Service Controls should add the Policy Denied audit log.